Amara runs support tooling at an agency, and a ticket gives her three identifiers that begin with `uprof_`. She needs to know which Workspaces they are attached to, and checking each Workspace by eye would take the afternoon.

Those identifiers are user profile IDs, and the Claude API's List Workspaces endpoint (`GET /v1/organizations/workspaces`) can filter on them. The optional `user_profile_ids[]` query parameter takes an array of strings and returns only the Workspaces that have one of the given user profiles attached. It accepts at most 10 IDs, so a longer list has to be split across several requests.

The filter limits pagination. The cursor parameter `before_id`, which normally fetches the preceding page, isn't accepted alongside `user_profile_ids[]`. Amara pages forward instead, passing the response's `last_id` as `after_id` on the next request while `has_more` is true.